**I noticed a lowercase "ancestralfire" item inside the AncestralFire plugin for Claude. What topics is that piece meant to handle?**

Its description on the Claude marketplace listing covers "Anything about the person's own family, family history or genealogy." The description then names the people it has in mind: the person's ancestors, grandparents, parents or relatives. It also takes in the person's family tree, along with how to start a tree or grow one. The wording is centered on the user's own family. This ancestralfire component is one of two items included in the AncestralFire plugin; the other is the Ancestralfire connector, which connects to mcp.ancestral-fire.com.